Agents for a crop-forecasting service run long data jobs on a node pool that has existed on Azure Kubernetes Service (AKS) for months. The team wants to lock down outbound traffic and asks what fixing the pool's built-in name resolver will interrupt.

In self-hosted Claude Managed Agents, sandboxes in `closed` or `gateway` egress mode won't start while they can reach LocalDNS, the DNS proxy on each AKS node. First run the test in the release archive's documentation. If it shows LocalDNS on, save Microsoft's LocalDNS configuration template as `localdns.json`, set the top-level `mode` to `Disabled`, and update the pool:

```bash
az aks nodepool update --resource-group my-group --cluster-name my-cluster --name mypool \
  --localdns-config ./localdns.json
```

The update reimages the pool's nodes. Commands running at that moment are stopped, so the long jobs would be cut off, but files in `/workspace` are kept.